Yuki notices that a risky delete produces a question in her terminal but is simply refused in the VS Code extension's chat panel. Both sessions use Claude Code's `auto` mode.

The command is a critical-path removal, a delete aimed at a location such as `~` or the working directory. When the `auto` mode classifier model doesn't decide it, Claude Code asks for approval in the terminal, with a time limit. Where that permission prompt isn't available, the default is a denial:

* the VS Code extension's chat panel
* the Desktop app
* a `-p` run or an Agent SDK session
* an in-process teammate, or a subagent started in the background

The denial outside the terminal applies in Claude Code v2.1.281 and later, as does the time limit. After a denial, Yuki can read the command and run it in her shell.